On Monday morning, the sole in-house lawyer at a catering company has twenty minutes to decide which expiring contracts need attention first. One deadline is exactly two weeks away, and he wants to know how urgent that counts as.

The renewal-tracker skill, part of the commercial-legal plugin in Anthropic's claude-for-legal GitHub repository, answers with its default mode, Mode 2. It shows what is coming up in the next 90 days, grouped into three urgency bands:

- Red: 0–13 days
- Orange: 14–44 days
- Yellow: 45–89 days

The bands are half-open intervals, which means each deadline lands in exactly one band. Days 14, 45 and 90 are boundaries, and each belongs to one band only. His two-week deadline is day 14, so it appears in orange. Day 45 appears in yellow, and day 90 falls outside the default window.